Marcus, a backend developer, wrote a tight IAM policy for the role Zoom uses to store his app's recordings. Now he sees "Permission denied."

In Zoom Video SDK BYOS (Bring Your Own Storage), this error means missing S3 permissions, according to the BYOS guide in the Zoom plugin of Anthropic's knowledge-work-plugins repository. The fix is to check that the IAM policy has all required actions. The guide's policy for Cross Account Access is:

```json
{
  "Version": "2012-10-17",
  "Statement": [
    {
      "Sid": "S3BucketList",
      "Effect": "Allow",
      "Action": ["s3:ListBucket", "s3:GetBucketLocation"],
      "Resource": "arn:aws:s3:::your_bucket_name"
    },
    {
      "Sid": "S3ObjectAccess",
      "Effect": "Allow",
      "Action": ["s3:GetObject", "s3:PutObject", "s3:DeleteObject"],
      "Resource": "arn:aws:s3:::your_bucket_name/*"
    }
  ]
}
```

Marcus compares his policy with these five actions and adds any that he left out, with the bucket-level actions on the bucket ARN and the object actions on the ARN ending in `/*`.